On `GET /v1/compliance/organizations/{org_uuid}/settings` in Anthropic's Compliance API, 404 Not Found covers four cases with one identical response: the organization is unknown, the ID is not a valid UUID, the organization lies outside your parent's tree, or your parent organization has no access to the endpoint. The status therefore says nothing about whether the organization exists. This effective organization settings endpoint is enabled per parent organization, apart from the rest of the Compliance API, so a 404 on every request calls for contacting your Anthropic representative.